Seeing "3 days" repeated through the cleanup rules, a developer at a car-wash franchise tells his manager that everything in the bucket for its Claude-based scheduling assistant disappears within a week. That reading is wrong.

In the Terraform file for a customer-held Amazon S3 bucket with Enterprise Frontier Safeguards (EFS), the rules for `slab/`, `media/`, `safeguards-data/slab/` and `safeguards-data/media/` contain no `expiration` block. They do not age out current objects of retained data. Only noncurrent versions expire there, after 3 days:

```hcl
rule {
  id     = "anthropic-media-noncurrent-expiry"
  status = "Enabled"
  filter {
    prefix = "media/"
  }
  noncurrent_version_expiration {
    noncurrent_days = 3
  }
}
```

Inventory reports differ. Under `inventory/` and `safeguards-data/inventory/`, current reports expire after 14 days and their noncurrent versions after 3. Adding his own expiry rule for the retained-data folders would make the bucket fail "Test setup", the Claude Console's check, or a later check.